To confirm that a research idea is scoped appropriately and has not already been thoroughly explored, Claude is instructed to gather two inputs from the scientist. One is a list of 2-3 key questions or gaps that the idea addresses. The other is what to look up in PubMed. These instructions come from Anthropic's Bio-Research plugin, whose scientific-problem-selection skill makes them Phase 4 of its Intuition Pumps ideation workflow, titled Literature Integration.